**Could a caching proxy on our network hand Claude Code an old copy of the org settings?**

Claude Code guards against that. Its request for server-managed settings, the configuration that Team and Enterprise Owners edit in the claude.ai console, carries this header:

```
Cache-Control: no-cache
```

The header is there so intermediate HTTP proxies don't serve a stale response. It concerns proxies between the client and the server, and is separate from Claude Code's own local cache at `~/.claude/remote-settings.json`. To stop clients from starting on that local copy, set `forceRemoteSettingsRefresh: true` in endpoint-managed settings (MDM or `managed-settings.json`), after confirming the network allows `api.anthropic.com`, since the CLI exits when it's unreachable.